**Q: What does Miro check before a Claude Cowork skill goes out to the whole team?**

Three things, according to Kate Hostetler, Senior Product Marketing Manager at Miro. In a Q&A with Anthropic about Claude Cowork, she said a shared skill gets a quality pass before it rolls out team-wide. The pass asks whether the skill cites sources, whether it respects data boundaries, and whether it conflicts with another skill. Hostetler treats shared skills as the place where quality standards live once many colleagues are building workflows, and this check happens ahead of the wider release.